If people still can't use Claude, a Claude for Government tenant administrator should look beyond the first unfinished required step in a Readiness checklist. That first step explains its block and comes with either a button to the page holding the fix or the name of the party it depends on, such as **Waiting on Anthropic**. The remaining unfinished steps in the tenant admin portal's checklist carry reasons of their own and sit under the heading **Also review**.